**Q: I'm building my first agent on the Claude API, and it calls several tools in a row. I'd love for Claude to stop and think between those calls. Is there a name for that?**

It's called interleaved thinking, a Claude API feature that lets Claude think in between tool calls. For an agent that runs a lookup and then chooses a second tool, this places thinking between the two calls.

Interleaved thinking launched in beta on May 22, 2025, the same day as Claude Opus 4 and Claude Sonnet 4. At launch, it was enabled by sending a beta header, which opts a request into a beta feature, with this value:

```
interleaved-thinking-2025-05-14
```